UKG Bryte is a plugin listed in the Claude marketplace that connects Claude to an organization's UKG HR and workforce data. Once it is added to Claude, a person can use it to find colleagues and look at org charts, check how much time off they have available, and submit and follow time-off requests. The marketplace listing sums it up this way: "Bring your UKG HR and workforce data into Claude: find people and org charts, check time-off balances, and request and track time off."